**Null baseline: the run that should fail**

The null baseline is the known-bad test for an eval of a Claude API application. It sends empty output, a constant answer, or the majority class (the most common label) through the whole pipeline before the first full pass. Failure is the correct result. A null baseline that doesn't fail shows that the grader, the function that assigns scores, is too lenient.